The Claude Science adoption roadmap from Anthropic recommends choosing pilot work whose value is obvious in the first session. It offers three examples: a single-cell dataset that would otherwise take three weeks, a CRISPR screen analysis, and a literature synthesis ahead of a program review. Picking this work belongs to the foundation phase, along with picking the pilot teams.